A security analyst manages the collector that receives event data from Cowork, and wants to see for herself what arrives there now that the Primary Owner has applied the HIPAA configuration.

This check applies to organizations that use Cowork monitoring, which sends Cowork events to the organization's OpenTelemetry collector. On one managed computer, she restarts Claude Desktop, runs a Cowork (local mode) task, which runs on that computer instead of in the cloud, and then inspects the events the collector received. She confirms that they contain none of these:

- prompt text
- model responses
- tool inputs

The monitoring check is the fourth step in confirming the HIPAA configuration in Claude Desktop. The first three are making sure Cowork is on for the organization, restarting the app, and finding the **HIPAA configured** label in the account menu.